# Decision guide: which optional Agent Skills fields to include

Every `SKILL.md` file in the Agent Skills format opens with YAML frontmatter, and that frontmatter needs `name` and `description`. The other four fields are a choice. Each question below settles one of them.

**Do you want to state the terms under which the skill is licensed?** Add `license`. A short value is recommended: either the name of a license, as in `license: Apache-2.0`, or a pointer to a license file bundled with the skill, as in `license: Proprietary. LICENSE.txt has complete terms`.

**Does the skill depend on a specific environment?** Add `compatibility` only if the answer is yes, and most skills do not need it. The field can name an intended product, required system packages or a need for network access, in 1 to 500 characters. A skill aimed at one product could say `compatibility: Designed for Claude Code (or similar products)`, and one with runtime needs could say `compatibility: Requires Python 3.14+ and uv`.

**Is there a property to record that the format has no field for?** Use `metadata`, a map whose keys and values are all strings. Clients can use it to store extra properties such as an author. Pick key names that are reasonably unique so that they do not collide by accident.

**Should certain tools be approved to run in advance?** Use `allowed-tools`, a single string with tools separated by spaces:

```yaml
allowed-tools: Bash(git:*) Bash(jq:*) Read
```

This field is experimental, and agent implementations may differ in their support for it.

Four answers of no leave you with valid frontmatter containing just `name` and `description`.